When a farm manager rejects a drone flight, the survey app's Go handler currently returns the ordinary text "no" as though the tool had succeeded. The developer wants the refusal marked as a failed call, and wants a ceiling on how long the exchange with Claude can continue afterward.

The tool runner (beta) in the Claude API's Go SDK, which automates the tool use loop, covers both. A denial is expressed by returning an error from the handler's approval gate, the check that sits before the work. Claude receives that error as a `tool_result`, the block carrying a tool's outcome, with `is_error: true`. The work never runs, so the drone isn't launched.

The developer should also keep `MaxIterations` set, since it bounds the loop. The manager's check must be safe to call in parallel, because handlers for one turn run concurrently.